**My secrets loader hands me the work secret in code, not as an env var. Can the worker take it directly?**

It can. In a self-hosted Claude Managed Agents per-session container, pass the per-session secret explicitly as `work_secret=` in Python, `workSecret` in TypeScript or `WorkSecret` in Go.

Without it, `EnvironmentWorker.handle_item()` falls back to `ANTHROPIC_WORK_SECRET`. It also reads the session, work and environment IDs from `ANTHROPIC_SESSION_ID`, `ANTHROPIC_WORK_ID` and `ANTHROPIC_ENVIRONMENT_ID`, so with those variables forwarded the call needs no arguments. Never log the secret, and keep `ANTHROPIC_ENVIRONMENT_KEY` out of the container, since that key reaches every session in the environment. Running on the secret alone requires Python SDK 1.5.0, TypeScript SDK 0.125.0 or Go SDK 1.72.0 or later.